**Can advisor use be capped in a Managed Agents session?**

Not through `max_uses`: in Claude Managed Agents the advisor has no such option, and it has no `max_tokens` or `caching` option either. Sessions do support an advisor, meaning a second model that gives the agent advice, but no tool definition is written for it. The setting lives on the agent, as the value below, with the advising model in `model`:

```
{"type": "enabled", "model": ...}
```

That object is assigned to `advisor` inside the agent's `multiagent` block.